**Q: Cloud session won't start in Claude Code. It says "Claude login not accepted · Run /login, then try again". Cause?**

The server refused to create the cloud session and returned a 401. It didn't accept the Claude login that your machine sent, usually because that login expired or was revoked.

The wording at the start of the line can vary. When the server gives its own reason, Claude Code puts that reason in the first part of the line. When it gives none, the line begins with `Claude login not accepted`, as yours does.

To recover, run `/login`, complete the sign-in, and then start the cloud session again.